**Briefing: Anthropic's "Cowork for Nonprofits" webinar**

"Cowork for Nonprofits" is a one-hour webinar from Anthropic, available on demand. Its featured speakers are Alex Lyons (Customer Success, Beneficial Deployments at Anthropic) and Melissa Heinz (Beneficial Deployments at Anthropic).

*The product.* Anthropic describes Cowork as "Claude you can hand off work to, not just chat with." In that description the user does two things: says what is needed and points Cowork at the source material. Cowork then returns a finished output.

*The format.* The session is organized around a demonstration. A real nonprofit deliverable is built live with Cowork, and it is then put on a schedule so that the next month's version is ready before anyone asks for it.

*What to bring.* Anthropic invites attendees to come with a report that their own team rebuilds every month. The stated aim is that they leave knowing how Cowork can build that report for them.

*The question of fit.* One of the webinar's listed topics is deciding when a job should be handed to Cowork instead of being worked through in a chat with Claude. The same topic covers the kinds of nonprofit work that Cowork is suited for.